A coding assistant built on Claude Fable 5.2 (`claude-fable-5-2`) runs sessions that last for hours. To keep the history tidy, its developer wrote a cleanup step that goes back and rewrites old messages, shortening long file dumps and fixing users' typos before the conversation is sent again.

That step collides with preserved thinking, which applies to Claude Fable 5.2. Thinking blocks are the parts of a conversation that hold the model's reasoning, and editing earlier turns invalidates them. Adaptive thinking is always on for Claude Fable 5.2 and can't be disabled, so the developer can't sidestep the issue by switching thinking off.

To keep thinking blocks valid, the assistant should leave earlier turns as they are. A correction can go into a new message, and a long file dump can be shortened before it first enters the conversation. Rewriting history afterward costs the validity of thinking blocks.